**Q: After comparing fingerprints, one certificate authority on our Claude Enterprise MCP tunnel matches nothing and nobody recognizes it. Just revoke it and move on?**

Follow the procedure for revoking an unused certificate, together with an Owner. It begins by ruling out an innocent explanation: the entry may be an old certificate authority (CA) that one of your installs still serves.

What happens next depends on that check. If the CA remains unexplained, you also carry out the response for a compromised MCP tunnel. Revocation doesn't replace that response, so it applies even when the Owner has already revoked the CA. A setup token's holder can add a CA until the token is revoked or expires, and such a CA stays listed afterward.